A high school trigonometry teacher, new to Claude, has photos of her whiteboard saved on her laptop. She wants Claude to turn them into a formatted handout but can't work out how to get the pictures into the conversation.

A Claude chat accepts files in two ways. She can click the (+) button in the chat bar, which lets her browse for the files and upload them. Alternatively, she can drag the files from their folder and drop them into the chat box area. The same steps apply to other course materials, such as handwritten notes saved as a JPEG or a class syllabus saved as a PDF. Once the photos are uploaded, she types a description of the handout she wants, and Claude works from what it sees in the images.